Ten sections carried the user from naming a process to checking the answers in an example form that Claude built in Claude.ai. The form opened with identification, current state and challenges, continued through inputs/outputs, constraints, technical details, decision points and metrics, and finished with additional context and review. This multi-step artifact, shown in Claude Academy's workflow improvement planner use case, was called the Nonprofit Workflow Improvement Assessment.